At a logistics startup, Mei is writing a Rust setup tool that should define the team's agents on Anthropic's platform, look one up, change it and show them all. She searched for `client.agents()` in her notes and found nothing.

Agents in Managed Agents are reached through the beta namespace of the Anthropic Rust SDK, at `client.beta().agents()`. To define one, she calls `create(AgentCreateParams)`, which sends `POST /v1/agents`. Looking one up is `retrieve(AgentRetrieveParams)`, which sends `GET /v1/agents/{agent_id}`. Changing one is `update(AgentUpdateParams)`, which sends a `POST` to that same path, `/v1/agents/{agent_id}`. All three return a `BetaManagedAgentsAgent` when awaited, so one display function can print any of the results. For the overview, `list(AgentListParams)` sends `GET /v1/agents` and returns `Page<BetaManagedAgentsAgent>`.